A startup founder has an agent prototype that works in a demo. Each attempt to ship it turns into weeks of writing code for retries, tool calls and keeping long tasks on track. He wonders whether that layer has to be built by hand.

Claude Managed Agents is Anthropic's suite of composable APIs for building and deploying agents at scale. It supplies three things for getting long-running agents into production: the harness, the security controls and the infrastructure.

The harness is the part that deals with tool calls, context handling and retries. Anthropic says it is tuned to Claude, so those three match how the model behaves. The founder can build with Claude Managed Agents on the native Claude Platform, on Claude Platform on AWS, or through Claude Managed Agents for Amazon Bedrock, which was announced in public preview.